Estate agents upload floor plans to a listing platform, and the product manager sketches a feature: the agent sends a plan, and the app returns both a written description and a picture of the rooms furnished. The developer is asked whether Claude Sonnet 5.6 can cover the whole thing.

It covers the first half. Claude Sonnet 5.6 accepts two kinds of input, text and images, and produces one kind of output, text. The app can send the floor plan image along with written instructions and get back a listing description or a written suggestion for furniture placement. Visual understanding is among the model's typical uses.

The furnished picture is outside what Claude Sonnet 5.6 returns, because it does not output images. The developer scopes the `claude-sonnet-5-6` call to reading plans and writing text, and treats the rendering as a separate component.